During a seminar, a law student claims that lawyers always resist new tools and that the current wave amounts to chatbots answering questions. Her professor asks her to find an opposing view.

Anthropic's guide "Claude for the legal industry" disputes both points. It says that across drafting, research, diligence and matter management, the legal industry has historically been fast to adopt any technology that drives productivity by accelerating repetitive workflows. It then says that today this technology is agentic AI, which it defines as "systems that act on the work, not just answer questions about it." The distinction is between a tool that replies and one that carries out the work. Both the historical claim and the definition are Anthropic's, and she should present them that way.